**Customer use**, as Anthropic's Verification Portal defines it, means a product or service that people outside your business use. Charging nothing doesn't change the classification, and neither does a design in which end users have no way to prompt the model. The portal can ask for this while you link an AWS account or a Google Cloud project. Its other answer, **Internal use**, fits assistants, coding help, or data analysis for you or your team.